A video editor's pipeline developer notices that S3 copies made by Claude's sessions began failing, even though they use a saved key and not the proxy's own AWS identity. The day before, an administrator had set `SELF_HOSTED_AGENT_PROXY_BLOCK_DANGEROUS_CLOUD_CALLS` to `all` on Claude Code's self-hosted Agent Proxy.

That variable adds best-effort blocks aimed at calls made as the proxy's cloud identity, but one type reaches further. With `all` set, or with the `storage` type listed, S3 and Cloud Storage copies made with another credential, such as a saved key, can also fail.

None of the other types (`secrets`, `credentials`, `compute`, `read-only`) applies to those credentials. The developer therefore can't count on the variable to restrain the saved key, and limits that key through its own permissions.